Claude's Compliance API carries Microsoft Purview sensitivity label IDs in a new field on upload events in its Activity Feed. Because the IDs arrive in the same feed, an organization's SIEM (security information and event management system) can read them with no new endpoint. Anthropic gives the example of setting an alert for the ID of a Highly Confidential label. Not every label or upload is covered.